Worried that finished conversations might vanish overnight, the developer of a model-railway layout designer is about to write a job that copies each one out the moment it ends.

With multiagent orchestration in Claude Managed Agents (beta), the transcripts stay put. Sessions are stateful resources, and their transcripts persist until you delete them. Old layout sessions remain stored, and clearing them is the developer's job.

The wider data-handling terms cover the `/v1/agents`, `/v1/sessions` and `/v1/environments` endpoints:

* **Zero data retention (ZDR):** not eligible. The single exception is self-hosted Managed Agents under Legacy ZDR.
* **HIPAA:** not eligible, which holds for every Managed Agents sub-feature, multiagent orchestration included.

For this app, the race to copy transcripts isn't needed. A more useful job deletes sessions that hobbyists no longer want, after saving anything from them that is worth keeping.